Requests from a beekeeping-supply shop's product-description script keep being refused with a message that says only that the signature was rejected. The developer has rotated his AWS credentials twice with no change.

On Claude Platform on AWS, two SigV4 signing mistakes produce this generic signature-rejection error with no specific diagnostic, so both are worth checking by hand:

- **Wrong service name.** The SigV4 service name must be `aws-external-anthropic`.
- **Region mismatch.** The signing region must match the region in the endpoint URL.

In cURL, both values sit in `--aws-sigv4`, whose format is `aws:amz:<region>:<service>`. A request to the host `aws-external-anthropic.us-east-2.api.aws` is signed with `aws:amz:us-east-2:aws-external-anthropic`. Signing that same request for `us-west-2` fails, and so does using any other service name. The error text won't reveal which of the two parts is off.